**I figured security hardening comes last, after everything is built and verified. Is that how the Code Modernization plugin orders things?**

That is correct. When the `modernize-status` command of Anthropic's Code Modernization plugin picks the next step, it follows this order:

1. preflight
2. assess
3. map
4. extract-rules
5. review, when rules are flagged for a person
6. brief, which needs approval
7. the brief's Phase 1 command: `transform`, `uplift` or `reimagine`
8. `verify`, for what was built
9. `harden`

Review is conditional on there being flagged rules, and the build command in step 7 is whichever one the brief names for Phase 1.